An intern at a used-book marketplace proposes a tidy finish to the leak response: wipe every Secret in the namespace except the newest one. That would remove one Secret too many.

The namespace belongs to a Helm install of an MCP tunnel in Claude Enterprise, where the team stores the connect token itself. The last step of replacing a leaked token deletes exactly one Secret, the old one whose name was recorded from `tunnel.connectTokenSecret` before the switch. That Secret holds the leaked token. The Secret named `mcp-tunnel` must be kept; on an install with another install name, keep the Secret with that name. Deletion comes only after no old pod is left, each new pod is Ready, and the pods are confirmed to read the new Secret's name and no other.